A bakery's part-time bookkeeper, Lena, needs a list of the contractors who may require year-end forms. Filtering the accounting software returns only three names, and she knows the shop paid more people than that.

The tax-season-organizer skill in Anthropic's small-business plugin warns about this trap in 1099 preparation. Flagging only vendors that carry QuickBooks' "1099 eligible" tag is a bad pattern, because many QuickBooks users never set that flag. The skill holds that silently missing contractors is worse than over-flagging.

Instead, the skill tells Claude to pull all vendors with USD 600 or more in payments. Claude then notes which ones are 1099-eligible according to QuickBooks and which are flagged by category heuristics, meaning rules of thumb based on category. The accountant makes the final call on that list, not Claude.